marketing-monday, the weekly growth brief skill in Anthropic's Small Business plugin, places two limits on what Claude puts in the brief. A quiet week is not to be padded: saying "Nothing material changed" protects the credibility of the week when something did change. The list of recommended actions is also capped at three, because, in the skill's words, "Four is a to-do list nobody works."